Homeowners chatting with a solar installer's quoting assistant sit through a long silence whenever it runs the roof-shading analysis. The application holds the whole conversation until that custom function returns.

The wait comes from the canonical client tool loop on the Claude API: while `stop_reason == "tool_use"`, run each tool, format its output as a `tool_result` block, and only then send the next request. A slow function delays that last step.

Async tools are an optional way to handle a slow user-defined tool, meaning one whose schema and code the developer wrote. The application answers the call with a `tool_result` block before the tool finishes, then sends the tool's output later. In this product, the shading call gets its reply while the analysis is still running.

Adopting async tools requires changing the canonical loop, which as written returns outputs only after each tool has run.